A new contributor has cloned Anthropic's commerce-agents repository and needs to find where the customer-facing assistant's configuration and prompt are kept, and whether the staff-facing assistant has its own copy.

The repository has two roles, the shopping agent for customers and the merchant agent for staff, and three locations for their core code:

- `commerce-common/commerce_common/` holds what both roles share, and its `__init__` lists the modules.
- `shopping-agent/core/shopping_agent/` holds types, `StorefrontBackend`, config, prompt, `tools/`, gates, enrichment and the executor.
- `merchant-agent/core/merchant_agent/` holds the merchant equivalents of those parts, plus two more files, `changes.py` and `analysis.py`.

The shopping config and prompt are therefore in `shopping-agent/core/shopping_agent/`, and the merchant role keeps its equivalents in its own core. Anything common to both roles belongs in `commerce_common`.